Asana's At-Risk Renewal agent, which summarizes renewals at risk in a daily digest, runs a global view first and then cuts by region. Each morning it automatically pushes the digest to the Chief Customer Officer, the Chief Revenue Officer and every regional customer success leader. The digest lands in a shared space, so those leaders can ask follow-up questions, such as what the leading indicators were behind a particular account's churn forecast. They can also coach the agent to remember things for the next run, Anthropic's September 29, 2026 article reports.